**Four lines of work inside an async Rust `main`**

To get text back from Claude Opus 5.6 in Rust, a function marked `#[tokio::main]` makes a client, assembles a request, awaits the response and extracts its text:

```rust
let client = Client::from_env()?;
let params = MessageCreateParams::builder()
    .model(Model::ClaudeOpus5_6)
    .max_tokens(1024)
    .messages([MessageParam::user("Hello, Claude")])
    .build();
let message = client.messages().create(params).await?;
println!("{}", message.text());
```

The project first needs two dependencies:

```bash
cargo add anthropic
cargo add tokio --features macros,rt-multi-thread
```

`Client`, `MessageCreateParams`, `MessageParam` and `Model` all come from the `anthropic` crate, the Rust SDK for the Claude API, which is a beta release.